**Q: I'm writing a decider for srt-proxy. I assume the headers I set in an allow verdict are capped the same way incoming request headers are. Correct?**

Yes. In version 1 of the protocol between srt-proxy (the standalone proxy of Anthropic's Sandbox Runtime) and its decider, the process that allows or denies requests, an allow's `setHeaders` is held to the same limits as a request, which for headers means 190 values and 64 KiB of names and values. An allow's `removeHeaders` is at most 190 names and 64 KiB, and a reason is at most 1 KiB. All sizes are in UTF-8 bytes.

A verdict past any limit breaks the protocol. That kills the link, every pending and later request gets 503, and the proxy shuts down.